The whole season of an amateur hockey league sits in one file, `fixtures.txt`, and the organizer's scheduling app is about to let Claude reshuffle games in it. The handler currently writes whatever values arrive, with no copy kept.

Two precautions apply when implementing the text editor tool on the Claude API, where the application itself performs the edits that Claude requests. First, always create a backup before allowing edits to important files. Second, validate all inputs to prevent unintended changes.

For the league app, the order is to validate, copy, then write. Validation covers every value in the `input` of Claude's `tool_use` block: `command` and `path`, plus `old_str` and `new_str` for `str_replace`, `file_text` for `create`, and `insert_line` and `insert_text` for `insert`. Once the values pass, the app saves a copy of `fixtures.txt` and applies the change, so a wrong reshuffle can be restored.